**Choosing a Corporate Legal skill for an M&A task in Claude Cowork**

The Corporate Legal plugin for Claude Cowork belongs to a set of twelve practice-area plugins for legal teams. Besides M&A diligence with cited tabular review, it covers disclosure schedules, closing checklists, house-format board consents and minutes, and entity compliance deadlines in multiple jurisdictions. Its M&A skills come already structured to walk a data room, pull out the provisions that matter on a change of control, and tie each finding to its source document. Which skill fits depends on the deliverable.

| What you need | Skill | What it does |
|---|---|---|
| Findings written as a memo | `/diligence-issue-extraction` | It reads VDR (data room) documents, extracts issues by house categories and materiality thresholds, and writes them in house memo format. |
| A grid across many documents | `/tabular-review` | It gives each document a row and each data point a column, with a source citation in every cell. |
| The material contracts disclosure schedule | `/material-contract-schedule` | It builds the schedule from diligence findings, using the purchase agreement's Material Contract definition and its schedule format. |
| House and deal context | `/cold-start-interview` | It runs the house cold-start interview (request list and prior memo), with a per-deal pass for deal-specific context. |

Since `/material-contract-schedule` draws on diligence findings, it needs those findings to exist first.

None of these skills is a requirement. If your admin manages plugins and Corporate Legal has not been made available yet, skip it and write a plain diligence prompt in Claude Cowork, which works without the plugin.